**I just pushed a pinned proxy setting to our fleet through MDM, and the profile shows as installed, but people who have Claude Desktop on 3P open are still on the old route. Did I miss a step?**

Most likely the restart. Claude Desktop on 3P reads the two proxy-pinning keys, `egressProxyUrl` (a fixed proxy address) and `egressProxyPacUrl` (a PAC script address), a single time at launch. A copy of the app that was already running when the configuration arrived has not picked up the new value. Have users quit Claude Desktop and reopen it, then confirm which proxy is in effect.

If a restart changes nothing, look at the version: releases before Claude Desktop 1.44121.1 ignore both keys and keep following the OS proxy settings.